**`data_analyst_agent.ipynb`: the starting notebook for the Claude Managed Agents cookbooks**

`data_analyst_agent.ipynb` is the notebook to open first in the `managed_agents` directory of the GitHub repository anthropics/claude-cookbooks. That directory teaches Claude Managed Agents, Anthropic's hosted runtime for stateful, tool-using agents. Before opening the notebook, set `ANTHROPIC_API_KEY` in your environment. Then load it in Jupyter and run its cells from top to bottom. The notebook builds an analyst agent that turns a CSV into a narrative HTML report using pandas and plotly.